Claude Sonnet 5.5 (`claude-sonnet-5-5`) differs from Claude Sonnet 5.6 in two major ways for Messages API code that is being migrated. Claude Sonnet 5.6 does not allow thinking to be disabled, and by default it returns errors for edits to earlier turns of a conversation. Effort, the request parameter that controls how much the model thinks, also has a new default: `medium` instead of `high`. The price per token does not change between the two models.